`is_error: true` on a Claude API `tool_result` block marks a client tool call that did not succeed, and it applies in two situations. One is an execution failure: the tool started and threw, as when a network error interrupts a request for weather data. The other is an invalid call: the `tool_use` block that Claude produced was faulty, for example because a required parameter was absent. A client tool here means a tool that your own code runs. The flag is the same in both situations, and the error text in `content` can tell them apart.